# Pull request description: add API reconciliation beside our Managed Agents webhook

**Summary.** Our billing report needs to observe every transition of our Claude Managed Agents (beta) sessions. Today it relies on webhooks alone. This change adds a job that lists and fetches the resources through the API and corrects our records.

**Why webhooks fall short.** They aren't a durable log, and an event can fail to reach us in three ways:

1. Its type had no subscribed endpoint when it was emitted. A later subscription doesn't backfill it.
2. Its last delivery attempt failed. The event is dropped, isn't queued, and nothing signals the loss.
3. Our endpoint was disabled at the time. Those events aren't replayed.

**How quickly case 2 happens.** Anthropic makes up to three attempts per endpoint and event, with jittered exponential backoff between 5 and 120 seconds. Any `2xx` acknowledges the event. A `3xx` disables the endpoint at the first attempt and gets no retry. Other failures count against the endpoint and are retried within that limit.

**How an outage becomes case 3.** If deliveries keep failing without interruption for a sustained period, the endpoint is set to `disabled` with `auto-disabled after sustained delivery failures`. The trigger is the length of the unbroken failure, not a delivery count, and a single `2xx` resets the window.

**Recovery steps added to the on-call notes.**

- Read the endpoint's machine-readable `disabled_reason`.
- Fix the cause.
- Re-enable the endpoint in Console, unless it has been replaced with a new one.
- Run the reconciliation job, because re-enabling restores future deliveries only.

**Unchanged.** The webhook handler stays in place for prompt notification of major state changes.